Reviewing a reply that the assistant left on a pull request, a tech lead named Oskar wants to know what it was shown before answering, and where that text gets assembled.

In Claude Code Action (anthropics/claude-code-action), this depends on the mode. Tag mode handles `@claude` mentions. Its `prepareTagMode()`, from `src/modes/tag/`, builds the prompt in three steps: it fetches GitHub data (`src/github/data/fetcher.ts`), formats it as markdown (`src/github/data/formatter.ts`), and writes it to a temp file via `createPrompt()`. The prompt includes the issue or PR body, comments, diff and CI status.

Agent mode runs tasks given through the `prompt` input. It uses `prepareAgentMode()` from `src/modes/agent/` and writes the user's prompt directly.

The repository's CLAUDE.md calls prompt construction "the most important part of the action", because it is what Claude sees. For a mention-triggered reply, Oskar starts with the fetcher and the formatter.